**Drafting a migration checklist before the target model is chosen**

*We're leaving Claude Opus 4.5, but management hasn't picked between Claude Opus 5.6 and Claude Opus 5.5. Can engineering start, or would the work be thrown away?*

Start now with the Claude Opus 5.6 migration guide. It lists what to change when moving from Claude Opus 4.5, which Anthropic deprecated on November 23, 2026, and most of those changes also apply if you end up on Claude Opus 5.5.

"Most" is not "all", so read "What's new in Claude Opus 5.6" as well. It describes how the two models differ. The choice itself depends on data retention: `claude-opus-5-6` is the default, and `claude-opus-5-5` is for organizations that can't meet the Claude Opus 5.6 data retention requirement.